**`CreateInference` with and without `anthropic-beta`**

`CreateInference` authorizes `POST /v1/messages` on Claude Platform on AWS, and it authorizes that route equally when the request carries the `anthropic-beta` header. The same rule holds for each route-mapped action in the `aws-external-anthropic` namespace: the action also covers beta variants of its route. No separate IAM action exists for beta requests, so a policy has no beta-specific action name to include.